**Process SEPs and conformance tests**

Process SEPs, the Model Context Protocol (MCP) proposals that deal with process, are exempt from protocol conformance-test requirements, according to SEP-3398 (Release Cycle Updates, accepted 2026-10-14). SEP-3398 is itself a Process SEP, and its implementation consists of contributor documentation and operational setup. It also states that existing release tooling can continue to perform publication.